**`Util.normalized_headers` in the Anthropic Ruby SDK**

`Util.normalized_headers` is last-wins by design: signed headers, a multipart `content-type` and a caller's `authorization` all rely on a later value replacing an earlier one. The one exception is `anthropic-beta`, whose values are comma-joined. Beta flags come from the `betas:` param, from per-endpoint defaults injected by the generator, and from OAuth, and all of them have to survive. The repository's CLAUDE.md adds that in hand-written code the generated `AnthropicBeta::*` constants age better than date literals.